`AWS_BEARER_TOKEN_BEDROCK` is the environment variable in which Claude Code expects an Amazon Bedrock API key, and the key is used for authentication. If you set the variable in a shell, it lasts for that terminal session. If you place it under the `env` key of a `settings.json` file, it applies every time `claude` runs.